More reliable 720p, virtual background support and a custom Zoom codec are the traits of the fallback video mode in Zoom's web SDK, which is WebAssembly mode. Adaptive bitrate, better congestion control and enhanced performance belong to the primary mode in SDK v2 and later, which is WebRTC mode. This comparison comes from the HD video resolution guide in the partner-built Zoom plugin for Claude, kept in the anthropics/knowledge-work-plugins repository on GitHub.